After a merger, an event-ticketing company has two support bots: one on Claude Models on Google Cloud (Google managed), the other on Microsoft Foundry (hosted on Anthropic). Both trim long organizer chats with custom code. The platform lead wants one shared list of allowed models before swapping that code for built-in summarizing.

A single list works. Threshold compaction, which summarizes older context at a token threshold, is offered in beta through the Messages API on both platforms for the same 17 models:

- Claude Fable 5.2, 5.1, 5
- Claude Mythos 5.2, 5.1, 5
- Claude Opus 5.6, 5.5, 5, 4.8, 4.7, 4.6
- Claude Sonnet 5.6, 5.5, 5, 4.6
- Claude Haiku 5.5

Microsoft Foundry (hosted on Azure) is a separate variant with a shorter list. Requests need the `compact-2026-01-12` beta header.